**Which skills ship with the Claude for commerce shopping agent? I went looking for a grounding skill and found nothing.**

Grounding isn't among them; those rules live in the system prompt. The shopping agent in Claude for commerce, an open-source reference implementation, has five skills, and each loads on demand:

- search and discovery
- purchase research
- planning toward a goal
- customer care
- memory and personalization

Rules that the agent needs on most turns are kept in the system prompt instead of in skills. Grounding, which means stating products, prices, availability, and store terms only from tool results in the conversation, is one of them. Cart and checkout semantics and presentation rules sit there too.